`mcp-client-2026-09-15` is the MCP connector's beta header. On the Claude API, sending it together with `inline-tools-2026-09-15` allows a tool definition inside a mid-conversation system message to be an MCP toolset. The response then records the tool list fetched from each server in an `mcp_tool_listing` block. Sending that block back pins the list.